The Avanquest PDF API Extension converts files into PDF as well as out of it; its Claude marketplace listing describes "converting PDFs to multiple formats and back." Three of the plugin's tools handle the direction that ends in a PDF:

```
html_to_pdf
img_to_pdf
txt_to_pdf
```

Each name starts with the input format (HTML, image or text) and ends in `_to_pdf`. Claude Desktop accesses them through the Avanquest PDF API.